A mapping company's agent server is answering API requests, yet nothing has been set up to execute the tile-conversion commands that the agent wants to run. The developer expected the server to run them itself.

In self-hosted Claude Managed Agents, `cma-server` serves the API and runs the agent loop, but it never runs an agent's shell or file tools. That job belongs to workers, programs that poll the server for work and run those tools in your sandboxes. A worker takes one of two forms: an `ant beta:worker` command or an SDK worker.

The developer needs to run workers, and the tile-conversion software belongs in the sandboxes where they operate. A worker does not isolate the agent's `bash` shell, so one started by hand should live in a disposable container or VM that holds nothing worth protecting.